# Code Review: Selecting Claude Haiku Rates by Prompt Size in Python

The change under review looks up Claude API prices for two Haiku models:

```python
def haiku_rates(model_name):
    # input, 5m write, 1h write, cache hit, output
    if model_name == "Claude Haiku 5.5":
        return (0.10, 0.125, 0.20, 0.01, 0.50)
    return (1, 1.25, 2, 0.10, 5)  # Claude Haiku 4.5
```

**Blocking: a tier is missing.** The Claude Haiku 5.5 tuple is right only for prompts up to 100,000 tokens. Above that size all five rates change: input goes from $0.10 to $0.50, output from $0.50 to $2.50, 5-minute writes from $0.125 to $0.625, 1-hour writes from $0.20 to $1, and cache hits from $0.01 to $0.05. Claude Haiku 4.5 has one listed tier, so its tuple stands: $1 input, $1.25 and $2 writes, $0.10 hits, $5 output.

```python
def haiku_rates(model_name, prompt_tokens):
    """USD per million tokens: input, 5m write, 1h write, cache hit, output."""
    if model_name == "Claude Haiku 5.5":
        if prompt_tokens <= 100_000:
            return (0.10, 0.125, 0.20, 0.01, 0.50)
        return (0.50, 0.625, 1, 0.05, 2.50)
    if model_name == "Claude Haiku 4.5":
        return (1, 1.25, 2, 0.10, 5)
    raise ValueError(model_name)
```

The comparison is `<=` because the lower tier runs up to 100,000 tokens and the higher tier covers prompts over that number.

**Units.** The original never stated them. Anthropic's prices are in USD per MTok, one million tokens, so callers divide token counts by 1,000,000 before multiplying.

**Field meanings.** The two write fields price the act of writing a prompt prefix to the 5-minute or the 1-hour prompt cache. The hit field prices reading a prefix from the cache, which also refreshes it.

**Maintenance.** Add a comment pointing to claude.com/pricing, where the most current prices appear.